A vault referenced by each session, not the agent definition, is where credentials for Model Context Protocol (MCP) servers come from in one of Claude Platform's products. The servers are declared on the agent, while secrets are kept apart from that declaration. This is the Managed Agents approach. By comparison, the Messages API's beta MCP connector has the caller pass the servers again on each request.